Coverage of the Claude Code Analytics API is limited to Claude Code usage on the Claude API. Other Claude Code deployments are outside what it tracks, so their sessions, commits and costs aren't part of its daily records. Organizations using Claude Platform on AWS view Claude Code usage on the **Usage** page in the Claude Console instead of calling this endpoint.